Two or three strong hooks are what Claude selects for opening a conversation with a contact. A hook might be the person's role in an active deal, their Spark persona in Common Room, a job change or company news, a page they visited that signals evaluation, or something they recently did themselves. Before choosing, Claude takes a brief look at the account, covering open opportunities, expansion or churn signals, activity among other contacts there and how this person's engagement compares. These are the last two steps of contact-research, a skill in the Common Room plugin.